`messages` and `tools` are sent again in each request of an async tools conversation on the Messages API: the same `tools`, and the whole history so far. In an example on `claude-opus-5-6` with a 4-minute `run_tests` tool, the third request contains five messages:

1. `user`: the task.
2. `assistant`: the `run_tests` call.
3. `user`: the running result, with `status: "running"`.
4. `assistant`: a text block and the `wait` call.
5. `user`: the result for `wait` and the test outcome.

The second request has only the first three. Async tools require Claude Opus 4.8 or a newer model.